**I hit an Agent SDK error that the troubleshooting guide doesn't list. Where do I report it?**

Use the GitHub issue tracker for the SDK language you're working in. There are two repositories:

- TypeScript: https://github.com/anthropics/claude-agent-sdk-typescript/issues
- Python: https://github.com/anthropics/claude-agent-sdk-python/issues

You can look through the open issues in `claude-agent-sdk-typescript` or `claude-agent-sdk-python` to see whether someone has already reported the same problem, or file a new one yourself. A new report should contain two things: the full text of the error, and the version of the SDK you're running.